**Per-request replay detection and Claude Tag gateways**

Per-request replay detection, which treats a repeated token ID (`jti`) as a replayed request, doesn't belong at a gateway connected through Claude Tag's federated agent access. Claude Tag reuses a token across a session's requests to the same gateway, so such a rule rejects almost everything. The gateway should depend on four checks instead: signature, audience, expiry, and subject.